**How to encode a value for an `Mcp-Param-{Name}` header**

An MCP client on the Streamable HTTP transport copies tool parameters marked `x-mcp-header` into `Mcp-Param-{Name}` headers. Model Context Protocol SEP-2243 (created 2026-02-04, Final) sets four rules that the client MUST apply in this order. Check the current MCP specification for changes made after the SEP was finalized.

1. **Convert the type.** Leave a `string` unchanged, write an `integer` in decimal (`42`, `-7`), and write a `boolean` as lowercase `"true"` or `"false"`.
2. **Check whitespace.** If the string starts or ends with a space or tab, use Base64.
3. **Validate ASCII.** If every character lies in 0x20-0x7E, continue to step 4. Non-ASCII characters call for Base64.
4. **Look for control characters.** Anything in 0x00-0x1F, or 0x7F, calls for Base64.

Base64 here means encoding the UTF-8 representation of the value and placing it between `=?base64?` and `?=`.

One more test applies to values that pass all four steps. A plain-ASCII string that already starts with `=?base64?` and ends with `?=` matches the sentinel pattern, the marker for encoded content. The client MUST encode it as well, to avoid ambiguity.

These cases make a useful check for an implementation:

| Input | Result |
| - | - |
| `"us-west1"` | `Mcp-Param-Region: us-west1` |
| `"Hello, 世界"` | `Mcp-Param-Greeting: =?base64?SGVsbG8sIOS4lueVjA==?=` |
| `"line1\nline2"` | `Mcp-Param-Text: =?base64?bGluZTEKbGluZTI=?=` |
| `"=?base64?literal?="` | `Mcp-Param-Val: =?base64?PT9iYXNlNjQ/bGl0ZXJhbD89?=` |

The first row is plain ASCII and passes through untouched. The second contains non-ASCII text, the third contains a newline, and the fourth matches the sentinel pattern.